`anthropic.NewToolResultBlock(id, content, isError)` is the Anthropic Go SDK helper that builds a `tool_result` block, the content block that reports a tool's output to Claude. Its first argument is the ID of the tool call being answered. The companion function `anthropic.NewUserMessage(blocks...)` is variadic and wraps the result blocks as a user turn for the conversation history.

```go
result := anthropic.NewToolResultBlock(block.ID, "5", false)
messages = append(messages, anthropic.NewUserMessage(result))
```